More precise results in targeted debugging come from naming specifics: URLs, user identifiers, time ranges and custom events. An open-ended investigation is handled differently, since a question in natural language is enough and the choice of tool is made by the plugin. This guidance appears in the marketplace listing of the LogRocket plugin, which connects Claude Code to LogRocket.